An insurance-quote agent handles long forms, and its developer wants it to launch extra copies of itself on busy days. His plan is to store his Claude API key in the agent's vault so its scripts can start new sessions.

On Claude Managed Agents (beta), an agent should not be given a Claude API key or a Claude API access token, even in a vault. Code in the sandbox could use it to call the Claude API directly and do anything the credential allows: starting sessions, deleting sessions, or using web search and web fetch. The agent's tool settings, approvals and budget do not apply to those calls.

In a `limited` environment, such calls succeed only if `allowed_hosts` lets the sandbox reach `api.anthropic.com`. The developer leaves that host off the list and starts extra sessions from his own application instead.